**`oid` in the federation rule: client ID or principal ID?**

*`az identity show` gives me both `clientId` and `principalId`. Writing the `match` block for an AKS pod that reaches the Claude API with Entra Workload Identity.*

Use `principalId`, the managed identity's object ID. It shows up as the `oid` claim in the Microsoft Entra token. In the Anthropic federation rule, `match` holds `audience` at its top level and a nested `claims` object with `oid` and `tid`:

```json
"match": {
  "audience": "<APP_ID>",
  "claims": {
    "oid": "9f8e7d6c-1a2b-3c4d-5e6f-...",
    "tid": "<TENANT_ID>"
  }
}
```

`tid` is your Entra tenant ID. For v2.0 tokens, `<APP_ID>` is the client ID of the app registration that represents the Claude API audience. The identity's `clientId` goes elsewhere, in the Kubernetes service account annotation.